**Handy idea: give the agent our Claude API access token so its scripts can query session state. Any downside?**

A serious one: it can defeat your approvals. In a Claude Managed Agents session with async tools, the agent starts scripts that make tool calls, and a script holding a Claude API access token or a Developer API key can confirm its own call. An `always_ask` gate then no longer means that a person decided. Don't give the agent either credential.

A self-hosted worker has an equivalent exposure, because its AWS or Google Cloud credentials let a script confirm its own call as well. Run tool calls somewhere they can reach neither those credentials nor the cloud metadata server.